A team planning to keep a library of PDFs ready for Claude needs to check sizes and lifetimes first. No single document may exceed 500 MB, and the organization's whole collection has to fit within 1 TB. Documents don't clear out after use: each one persists until deletion, or until its expiry if it was given one. These limits belong to the Files API, through which files are uploaded for Messages API requests.